The GitHub proxy handles GitHub operations made from the VM of a Claude Code cloud session in Anthropic-hosted environments. Each operation passes through the proxy, which attaches the user's credential on the server side. The GitHub credentials themselves stay encrypted on Anthropic's servers and never enter the session's VM, the virtual machine where the cloud session runs.